**How much does Claude Sonnet 5.6 cost per token?**

*I'm putting together a cost estimate. What are the base rates for Sonnet 5.6, and is there a cheaper way to run bulk jobs?*

Claude Sonnet 5.6 (`claude-sonnet-5-6`) is priced at $2 per million input tokens and $10 per million output tokens. Anthropic abbreviates a million tokens as MTok, so you will see this written as $2 / MTok and $10 / MTok.

For bulk jobs, requests sent through the Batch API get a 50% discount on both input and output, which works out to $1 and $5 per million tokens. As an example, a workload of 10 million input tokens and 1 million output tokens costs $30 at base rates and $15 through the Batch API.